An events team is planning a conference. They need a loose space to brainstorm session themes together, and then a multi-tab budget where several people adjust the same figures. So far they have been photographing sticky notes and emailing spreadsheet copies.

Two beta artifact templates in Claude cover these steps; templates are the starting points for new artifacts. Whiteboards (beta) lets the group think through ideas with Claude on a shared board. Sheets (beta) builds spreadsheets with Claude, supports formulas across tabs, and lets people edit the same cells together.

On Team plans, both templates are on by default. On Enterprise plans, both stay off until an owner turns them on. If this team is on Enterprise, an owner opens Organization settings > Artifacts and enables Sheets and Whiteboards under Templates.